**Two Mythos versions in, one out**

Claude Mythos 5.2 and Mythos 5.1 are included and Mythos 5 is missing on one sixteen-model list for compacting a conversation while it continues. The other fourteen entries are Claude Haiku 5.5, four Sonnet versions (4.6, 5, 5.5, 5.6), six Opus versions (4.6, 4.7, 4.8, 5, 5.5, 5.6) and three Fable versions (5, 5.1, 5.2). This is the background compaction beta as offered via the InvokeModel API on Amazon Bedrock (bedrock-runtime).